Priya Raman runs engineering at a small property management firm, and she has two ideas for using Claude: turning each maintenance report into a work order, and giving tenants an assistant that takes any request they type. She assumes one design will serve both.

Building on the Claude API usually means choosing between two architectural approaches. A workflow is a predefined series of calls to Claude that solves a known problem. An agent gives Claude a set of basic tools and expects it to form its own plan for using them. Each carries distinct advantages and trade-offs, so they suit different scenarios.

Her work orders follow steps she can picture in advance, which points to a workflow. The tenant assistant faces tasks she cannot list ahead of time, which is where an agent fits, at the price of less predictable behavior.